**Q: Two bugs: Claude calls extra tools it doesn't need, and it sends IDs in the wrong format. Same fix?**

They need different fixes, in different parts of your Claude Messages API tool definitions.

When Claude calls the wrong tool, or more tools than the question needs, change the `description`. Say what each tool does and when to use it, and combine tools that overlap.

When Claude passes a value of the wrong type or format, change the schema and the examples. Give the format in the parameter's own description inside `input_schema`, such as "Full Meridian job number in the format MEG-YYYY-NNNN, e.g. MEG-2026-0142." Then add `input_examples`, which must be valid against the schema or the API returns a 400 error.

For each failure, change only the part at fault and rerun your eval (scored test questions).